Text chunking, text embeddings, BM25 lexical search, reranking results and contextual retrieval all appear in one part of Claude Academy's training for Claude on Vertex AI. That part also presents the full RAG flow, its implementation and a multi-index RAG pipeline. RAG abbreviates the module's title, "Retrieval Augmented Generation", and the course that holds it is "Claude with Google Cloud's Vertex AI".